# How to upgrade an application past Anthropic PHP SDK 0.45.0

Version 0.45.0 of the Anthropic PHP SDK (2026-08-31) changed how several existing beta calls behave.

1. **Separate SDK calls from raw HTTP.** `$client->beta->files` and `$client->beta->skills` dropped the `files-api-2025-04-14` and `skills-2025-10-02` headers. Their results match `$client->files` and `$client->skills` in shape, typed as `Anthropic\Beta\…` classes. A raw request that keeps a dated header still gets the beta shape, so an application that uses both paths sees two formats.

2. **Rewrite manual file pagination.** `$client->beta->files->list()` returns an `Anthropic\PageCursor` with `data` and `nextPage`, and paginates with `page` / `ids`. It formerly returned an `Anthropic\Page` with `data`, `hasMore`, `firstID` and `lastID`, paged by `beforeID` / `afterID`. Loops built on `pagingEachItem()` need no edit:

```php
foreach ($client->beta->files->list()->pagingEachItem() as $file) {
    var_dump($file);
}
```

3. **Audit Skill deletion.** `$client->beta->skills->delete($skillID)` no longer refuses when versions exist. It deletes them along with the Skill and returns `Anthropic\Beta\Skills\BetaDeletedSkill` rather than `SkillDeleteResponse`.

4. **Check webhook handlers.** For beta webhooks, `unwrap` now verifies signatures, and `parse_unverified` was added alongside it.

5. **Adopt the additions you need.** The release brought organization compliance settings to the Admin API and name sorting for the user profile list with `order_by=name`. Further user profile features needed later versions: `external_user_details` and the `user-profiles-2026-09-04` beta value came in 0.48.0 (2026-09-10), and a `workspace_id` parameter on the user profiles methods came in 0.49.0 (2026-09-15).